Kenji runs infrastructure for a game studio and tracks which credential store belongs to which environment in a spreadsheet that keeps drifting out of date. He would prefer the labels to travel with the store itself.

Vaults in the Claude API's Managed Agents beta, which store credentials that agents use during sessions, can carry such labels. Create a Vault (`POST /v1/vaults`) takes an optional `metadata` body parameter: a map of arbitrary string keys to string values attached to the vault. The limits are 16 pairs at most, 64 characters per key and 512 characters per value, so Kenji should keep his labels short and few. The returned vault object includes the `metadata` map.

```json
{
  "display_name": "Example vault",
  "metadata": {
    "environment": "production"
  }
}
```